Seven skills and a connector to app.endgame.io make up one plugin in the Claude marketplace. Two of the skills cover meetings (meeting-prep and meeting-follow-up), two are reviews (call-review and pipeline-review), and the remaining three are account-brief, customer-evidence and stakeholder-map. The package that contains all eight components is the Endgame plugin, and its connector carries the same name, Endgame.